A language-tutoring service runs several Python workers that talk to Claude, and each needs different monitoring behavior. One should record lesson content, another should record nothing, and a third should label calls by chat. The developer is looking for the place where such choices are made.

In the Anthropic Python SDK, OpenTelemetry tracing is configured through the `open_telemetry` argument of the `Anthropic(...)` constructor. The argument takes either a dict or the value `False`. Dict keys include `tracer_provider`, which selects the OpenTelemetry tracer provider to use, `traces`, which holds settings such as `content_mode`, and `conversation_id`, which sets a conversation ID. Passing `False` turns off spans, the records of traced calls, for that client.

```python
from anthropic import Anthropic
from opentelemetry.sdk.trace import TracerProvider

provider = TracerProvider()

client = Anthropic(
    open_telemetry={"tracer_provider": provider, "traces": {"content_mode": "content"}}
)
quiet_client = Anthropic(open_telemetry=False)

labeled = client.with_options(
    open_telemetry={**client.open_telemetry, "conversation_id": "conv_42"}
)
```